**Q: I want to benchmark every advisor that Claude Haiku 4.5 can be paired with. How many runs am I signing up for?**

Seventeen. In the beta advisor tool, the executor is the request's top-level `model`, and the advisor is the `model` inside the tool definition. With Claude Haiku 4.5 executing, the accepted advisors are:

- Claude Opus 5.6, 5.5, 5, 4.8, 4.7 and 4.6
- Claude Sonnet 5.6, 5.5, 5 and 4.6
- Claude Mythos 5.2, 5.1 and 5
- Claude Fable 5.2, 5.1 and 5
- Claude Haiku 5.5

Any other pairing returns a `400 invalid_request_error`. Covered Models such as Claude Opus 5.6 also require 30-day data retention unless your organization qualifies for zero data retention with them, and Claude Platform on AWS lists no Mythos models.